Rust developers can reach Claude through Microsoft Foundry, Amazon Bedrock, Claude Platform on AWS, Claude Models on Google Cloud (whether Anthropic managed or Google managed), or the Claude API. One Anthropic software development kit works with every one of these platforms: the Rust SDK for the Claude API, which became available in public beta on December 16, 2026.